SK Telecom (SKT) selected Claude after evaluating multiple large language models against three requirements: brand safety, natural communication abilities, and the performance of the Amazon Bedrock integration. Brand safety came first. Eric Davis, Head of AI Tech Collaboration Group at SKT, explained in Anthropic's case study: "For us, brand safety is crucial—anything that tarnishes the brand is just a no-go. Anthropic's huge focus on safety really stood out."